Mei, a QA engineer at a fitness app company, is writing test cases for an internal service that renames Claude API keys and changes their status. She wants to simulate the "forbidden" responses the service might meet.

The service calls Update API Key, the beta Claude API endpoint `POST /v1/organizations/api_keys/{api_key_id}`. Two of its endpoint-specific errors come with HTTP status 403: `api_key_requester_unconfirmed` and `sandbox_egress_restricted`. Since both share the same status, the number alone does not distinguish them. The service has to read `error.details.error_code` in the response body, where the code appears. Mei writes one test for each 403 code and checks that the service reports them separately. She adds a further case for the Claude API's general HTTP errors, which this endpoint can return too.